`GET /v1/organizations/users?limit=10` lists the members of an Anthropic organization over raw HTTP. It is a list endpoint of the Claude Admin API, which lives under `https://api.anthropic.com/v1/organizations/*`. Called with curl or another HTTP client, it returns one page per request. Further pages are fetched with cursor pagination, in additional requests that the caller makes.

```http
GET /v1/organizations/users?limit=10
```